**Newbie here. A change made my Claude API app faster, so I wrote "kept" next to it. Is that all the record needs?**

Add whether it costs quality or money. In a measured latency search, which weighs many speed changes on an eval, every kept change carries that note along with its one-line reason. A kept change that costs either one is called a trade.

For example, a change that shortens the wait but raises cost per task is a trade, and so is one that shortens the wait while giving up some quality. The label matters at the next stage: kept changes that aren't trades are switched on together as one combination, and each trade is then added to that set one at a time.